**Q: We have agents on Claude Opus 4.6 and Claude Opus 4.8 in self-hosted Claude Managed Agents, using the `anthropic` provider. Can either one go faster with fast mode?**

Neither will. Claude Opus 4.6 accepts `speed` set to `"fast"` but runs at standard speed anyway. For Claude Opus 4.8, your server refuses the setting, just as the Claude API does.

The models for which the server accepts fast mode by default are Claude Fable 5.2, Claude Opus 5.5, and Claude Opus 5. That default holds with the `anthropic` provider and with a model gateway that uses the `anthropic-messages` format, so moving the agents to one of those three is the way to get fast mode.